Each afternoon, a script at a podcast-transcription service works out the team's real price per token on the Claude API by dividing spending by token counts "from a week ago until right now". The developer is unsure whether the two reports cover equally fresh data.

With the Usage and Cost Analytics API, the range for this calculation follows two rules. First, `starting_at` and `ending_at` both fall on UTC midnights. Second, `ending_at` must be at or before the earlier of the `data_refreshed_at` values returned by `GET /v1/organizations/analytics/cost` and `GET /v1/organizations/analytics/usage`.

Suppose `/cost` returned a `data_refreshed_at` of 03:00 UTC on the 10th and `/usage` returned 22:00 UTC on the 9th. The earlier value is 22:00 on the 9th, so the latest usable `ending_at` is the midnight that begins the 9th. The script sends that same range to both endpoints and then divides.